**I already have an enum for the Messages API `stop_reason`. Do advisor results need a separate one?**

You can reuse it. The `stop_reason` inside an advisor result takes the same values as the top-level Messages API field, but it describes the advisor sub-call, the separate inference in which the advisor model produces guidance for the executor model. Expect `"end_turn"` typically, and `"max_tokens"` when the advisor ran into its cap.

Make the field optional in your types. The advisor tool (beta) includes it only when the tool definition sets `max_tokens`. In that case both `advisor_result` and `advisor_redacted_result` carry it, so you can detect a capped call even with an advisor such as `claude-opus-5-6`, whose advice is encrypted.